**Scrubbing an old memory version from Python**

Clearing the content from a past snapshot in a Claude Managed Agents memory store (beta) takes two identifiers: the ID of the memory version, and the ID of the store it belongs to. The snapshot must not be a live memory's current head. With those values available as `version_id` and `store.id`, Python code performs the scrub, keeping the record of who did what and when, by calling `redact` on `memory_versions`:

```python
client.beta.memory_stores.memory_versions.redact(
    version_id,
    memory_store_id=store.id,
)
```